`dispatcher.retentionDays` and orphaned `/workspace` volumes are the two Kubernetes file-loss risks to handle on the old release of self-hosted Claude Managed Agents. Release 0.17.0 and earlier can delete files that a session still needs when `dispatcher.retentionDays` exceeds `0`. Set it to `0` and apply that to the old release, through Argo CD or a similar tool if you use one. Upgrading from 0.16.0 or earlier can also permanently delete the `/workspace` volumes of sessions that were deleted or lost in a restore, so copy needed files while the old release is running.